Parsing every tool-input event separately as JSON fails on a Claude Messages API stream. In one `claude-opus-5` weather call, the first piece was an empty string, and the word "Francisco" was split across two later pieces. Only the concatenation of all six forms the valid object `{"location": "San Francisco, CA"}`. Options include joining the strings before parsing, using a partial JSON parser such as Pydantic, or relying on the SDK streaming helpers, which in Python and TypeScript expose the parsed `input` incrementally. The pieces travel in the `partial_json` field of `input_json_delta` deltas.